Ingrid runs IT for a logistics group where everyone has an address at the same email domain, but two divisions log in through different company sign-in systems. She wants both to reach Claude, and she hopes this will also keep each division's data apart.

Split domains cover the first wish only. The feature lets one verified domain of a Claude parent organization sign in through more than one identity provider (an SSO application, such as one in Okta or Microsoft Entra ID), and Ingrid can choose who sees each provider on the sign-in page. It is in beta for parent organizations enrolled in centralized management, on Enterprise plans and Claude Platform.

Her second wish is outside its reach. Split domains change sign-in and nothing else. They don't separate data, and they don't decide which child organization a person lands in.